**Q: Since `ip-legal` covers patents, I assume I can have it draft claims for a new application?**

You can't. The IP Counsel Plugin in Anthropic's claude-for-legal repository does not draft patent claims. Its README takes the position that patent prosecution with claim strategy is a specialist craft, one that needs a patent agent or patent attorney and should not be outsourced to a generalist tool. The README limits the plugin's patent work to four things: freedom-to-operate (FTO) triage, which asks whether a product is blocked by someone else's patent; review of IP clauses in agreements; portfolio renewal tracking; and infringement triage. Claim drafting stays with the patent agent or attorney.